**Claude kicked off a few things in the background and I've lost track. Where do I see them, including the ones that are done?**

Type `/tasks` in Claude Code. It lets you view and manage the background work in your current session, and the list includes subagents (helpers to which Claude delegates side tasks) that have already finished. The scope is the session you're in.

If a colleague mentions `/bashes`, that is another name for the same command. Claude Code runs `/tasks` immediately even while Claude is responding, so checking on background work doesn't interrupt the answer in progress.